**Q: `DefaultHttpxClient` has "httpx" right in the name, so I assume I have to swap it for some new class now that the Anthropic Python SDK v1 uses `httpx2`?**

No swap is needed. The SDK's own re-exports already point at `httpx2` in v1 and keep working unchanged:

- `anthropic.Timeout`
- `anthropic.DefaultHttpxClient`
- `anthropic.DefaultAsyncHttpxClient`
- `anthropic.DefaultAioHttpClient`

Code such as `from anthropic import Anthropic, DefaultHttpxClient` stays as it is. What has to change is anything you construct yourself from the old `httpx` package and pass along. For example, an `httpx.HTTPTransport` given to `DefaultHttpxClient` as `transport=` must now come from `httpx2`, and writing `import httpx2 as httpx` is the simplest way to do that.